State should be stored under `engagementId`, the identifier of an engagement, in the pattern that Claude's partner-built Zoom plugin confirmed from Zoom samples. That persistence is the last of four listed steps. Ahead of it come configuring capabilities, querying engagement context and status, and subscribing to events that signal an engagement change. The plugin's contact-center samples validation names this the lifecycle of a Contact Center App on the Zoom Apps SDK.